**Q: We split long documents into pieces because Haiku tops out at 200K tokens of context. Is that ceiling still there?**

Only on Claude Haiku 4.5. That previous-generation model, which is still served, has a 200K context window and 64K max output. Claude Haiku 5.5 raises the context window to 1M tokens and max output to 128K, which is five times the context and double the output.

Two details matter before you drop the splitting. Claude Haiku 5.5 has a newer tokenizer that counts the same text as about 30% more tokens, so your documents measure larger there. It also charges $0.50 / $2.50 per MTok (million tokens) for prompts above 100K tokens, against $0.10 / $0.50 for prompts of 100K or fewer.